**`id` or `message_batch_id` after deleting a batch?**

*My cleanup script has always logged `id` from the response when it deletes a Message Batch through the Claude API. That's the proper field, isn't it? I noticed a `message_batch_id` there too and assumed it was something else.*

They hold the same thing, and `message_batch_id` is the one to use. In the `DeletedMessageBatch` object returned by `DELETE /v1/messages/batches/{message_batch_id}`, the `id` field is deprecated in favor of `message_batch_id`, and `id` always has an identical value:

```json
{
  "id": "msgbatch_013Zva2CMHLNnXjNJJKqJ2EF",
  "message_batch_id": "msgbatch_013Zva2CMHLNnXjNJJKqJ2EF",
  "type": "message_batch_deleted"
}
```

Switching your script to read `message_batch_id` leaves the logged batch ID unchanged and takes you off the deprecated field.